The full Confluence or Notion editor, signed into a person's own account, can appear beside a Claude conversation in place of a limited preview. When space runs short, the chat can be hidden or the tool taken to full screen, and the person keeps working in the tool itself. This applies to connected tools that support it and comes from the November 10, 2026 expansion of Claude's interactive connectors.